**Offline access** and `billing:attribution` are two settings on the **Permissions** tab of an OAuth app in the Claude Console, with `billing:attribution` listed under **Billing**. In Linked billing, a Claude Platform OAuth beta that lets customers pay for Claude usage through their own Claude organization, both must be on before a customer on the deprecated `org:billing_attribution` scope can be given their own tokens. Turning them on doesn't issue tokens by itself. The app also needs a default workspace, and the customer has to approve again for `billing:attribution offline_access`.